**Q: I disagree with some assumptions in the biotech valuation Claude built. Are the numbers fixed?**

They can be adjustable, as in a worked biotech due-diligence example. There Claude built a downloadable .xlsx model, `meridian-therapeutics-pipeline-model.xlsx`, with adjustable inputs for all key variables. Changing any assumption recalculates pipeline NPV (net present value) and the dilution scenarios automatically. The accompanying interactive dashboard lets you toggle between scenarios and adjust probability of success, peak sales, discount rate and timeline delay while the valuation recalculates in real time. Per-share estimates depend on your discount rate, probability weights and dilution assumptions, so set those to values you'd defend. The projections reflect your inputs and may not match actual outcomes.